Before recommending a tool to his legal department, an operations manager named Tomás wants an inventory of its parts, so he can tell the lawyers what they would be getting.

The Product Legal plugin in the Claude marketplace includes seven skills:

- cold-start-interview learns the user's risk calibration.
- customize changes one part of the practice profile.
- feature-risk-assessment looks deeper at a single feature or product area.
- is-this-a-problem answers quick questions.
- launch-review runs a full review of a launch.
- marketing-claims-review checks marketing copy.
- matter-workspace manages workspaces for multiple clients or matters.

Listed alongside these is launch-watcher, which runs daily and monitors the launch tracker (Jira or Linear) for upcoming launches that likely need legal review. Tomás can report that Product Legal covers setup, adjustment, reviews of different depths, workspace management and daily monitoring.